Anthropic needs a way to obtain an identity provider's signing keys when an organization registers that provider for Workload Identity Federation on Claude Platform. The choice of method is recorded in a discriminated union, an object whose `type` decides its form, stored in the field named `jwks`. That field belongs to the resource that registers the OIDC provider with the organization: the federation issuer, whose IDs start with `fdis_`.